A security check of a Claude Managed Agents (beta) agent in Claude Code covers more than the agent's own configuration. Recent sessions are read, and so are the agent's scheduled deployments. The environments and vaults used by the agent, those sessions and those deployments are read too. All of this happens after the guide "Secure your Managed Agents deployment" has been fetched for comparison. The read-only subcommand that does it is `/claude-api managed-agents-secure`, in the `claude-api` skill bundled with Claude Code.